A user's connectivity problem can involve more than one Zscaler product: private access (ZPA), internet access (ZIA), digital experience (ZDX) or the client connector (ZCC). For an end-to-end investigation across all four, the Zscaler plugin for Claude has a skill that begins with the status and enrollment of the ZCC client and then moves to scores and metrics from ZDX. The skill is called `cross-product-troubleshoot-user-connectivity`.